# Decision Guide: Where to Put a `cache_control` Breakpoint

In Claude API prompt caching, a breakpoint is a `cache_control` marker that ends a cacheable prefix. The request renders as `tools` first, then `system`, then `messages`, and a breakpoint covers what is rendered before it. The right location depends on what your requests have in common.

**Many requests share one large system prompt.** Mark the last system text block:

```json
"system": [
  {"type": "text", "text": "<large shared prompt>", "cache_control": {"type": "ephemeral"}}
]
```

**Those requests also carry tools.** The same marker is sufficient. Tools render ahead of the system prompt, so the breakpoint on the last system block caches the two together.

**The requests are successive turns of one conversation.** Mark the last content block of the newest turn, shown here in pseudocode for the last user turn:

```
messages[-1].content[-1].cache_control = {"type": "ephemeral"}
```

Every later request then reuses the whole conversation prefix that came before it. Breakpoints set on earlier turns remain usable read points, which is why the hits accumulate over the life of the conversation.

**You are unsure which side of a breakpoint some content belongs on.** Ask how often the content changes. Material that is fixed for good goes early, before any breakpoint. Material that varies by session follows the global prefix and is cached for that session. Material that changes with each turn goes at the end, after the last breakpoint.